Stage managers at a community theater ask a Claude-powered helper about rehearsal times. Most actions on their hosted calendar are welcome, but wiping the schedule or publishing it should happen only after a person confirms.

A denylist fits. In the MCP connector (beta, Messages API), which connects Claude to remote Model Context Protocol (MCP) servers, tools are enabled by default. The developer leaves `default_config` out of the `mcp_toolset` and disables only the unwanted names in `configs`:

```json
{
  "type": "mcp_toolset",
  "mcp_server_name": "google-calendar-mcp",
  "configs": {
    "delete_all_events": { "enabled": false },
    "share_calendar_publicly": { "enabled": false }
  }
}
```

Every tool not named here stays enabled. Denylisting write or destructive tools in this way is the recommended approach in two cases: when the assistant is meant to be read-only, and when a human confirmation step should come before any state change, as at the theater.